**I thought `rendered.yaml` was only for reading. Can it actually deploy a Claude Enterprise MCP tunnel?**

It can. The file that `helm template` produces from the tunnel chart can be applied with `kubectl apply` or through Kustomize, and then you watch the rollout:

```bash
kubectl apply -f rendered.yaml
kubectl -n mcp-tunnel rollout status deployment/mcp-tunnel
```

The condition is your certificate choice. Both `kubectl apply` and Kustomize need the **Your own server certificate** option, in which you create a dedicated certificate authority and issue the proxy's certificate yourself. That deployment runs no setup component and no renewal job, so you renew the certificate before it expires. The **Setup token** and **Your own CA** options don't work with these two methods.